**I build on MCP servers a fair bit. For MindMeister's, which tools deal with sharing and with the people on a map?**

Three tools in the MindMeister MCP server, which connects a MindMeister workspace to an AI assistant such as Claude, relate to sharing:

```
mm_share_links_create
mm_share_links_delete
mm_collaborators_list
```

The first two create and delete share links, and MindMeister says that an authorized assistant can share maps as view-only links. The third, `mm_collaborators_list`, lists collaborators. It is the only collaborator tool in the list MindMeister publishes for its Claude marketplace plugin.